`admin` is the broadest of the five organization-level roles in a Claude Console organization on Claude Platform. It includes everything that `user`, `claude_code_user`, `developer` and `billing` allow (using playground and Claude Code, managing API keys, managing billing details), and it alone adds user management. The role also unlocks two credentials for the Admin API, the programmatic interface for organization management: a member needs it to provision a Console Admin API key, and a user needs it to obtain an `org:admin` access token.